Last month Hannah, a systems administrator at a publishing house, turned down the editors who wanted a document tool connected to Claude. Management has changed its mind, and she tries to reverse her decision by script. The call is rejected.

The Admin API's Approve Connector Request endpoint (`POST /v1/organizations/connector_requests/{directory_connector_id}/approve`) answers with HTTP 400 and error code `connector_request_denied` when the Connector Request, meaning members' gathered requests for one directory connector, was denied and no member is waiting on it. A request in that state cannot be approved.

Hannah has two ways forward. The connector can be enabled in claude.ai's settings. Alternatively, she removes any Connector Request Block, which stops members from asking, and approves after a member asks again. This Connectors API endpoint is in beta (`anthropic-beta: ce-connectors-2026-09-16`) and is limited to Claude Enterprise organizations without HIPAA readiness enabled.